A Claude Code self-hosted runner that has lost the ability to poll remains in the count of registered, scraped runners, so a fixed fleet can stay above its minimum while polling is broken. Two sample Prometheus alerts report that state: `ClaudeRunnerPollStale`, for over 60 seconds without a poll, and `ClaudeRunnerPollErrors`, for failing PollWork calls. Both should stay loaded next to the count-based alert, `ClaudeRunnersBelowFloor`. These runners execute cloud sessions on your hosts under a public beta for Team and Enterprise plans.